Availability errors on the Claude Admin API's IP allowlist endpoints (beta) point to the organization or the environment. 400 `organization_type_not_supported` means the type isn't served, such as an organization no longer on Claude Enterprise. 403 `ip_allowlist_changes_disabled` means Anthropic sets the list, so you can read it but not replace it; contact Anthropic support. 403 `sandbox_egress_restricted` means the request came from a Claude sandbox with restricted network access, so send it from outside the sandbox. An organization managed by a cloud platform gets 403 or 404.